**Echoed `allow`: the signal to execute an approved call**

The echo of an `allow` is the server repeating your approval on the event stream of a Claude Managed Agents session. A confirmation for a closed custom tool call gets no echo, even though the request returns 200, so a client that real users depend on runs the tool only after the echo appears. The echo may wait for earlier calls in the same turn. Answer those calls right away and don't hold them until the echo arrives.